A genealogy agent spends hours tracing a family through records on the Claude API. Partway through, the work turns into simple formatting, and the developer would like to move to another model or lower the top-level `effort`. Made at a random turn, the switch rebills the long history as uncached input.

Both changes break the prompt cache: caches are per-model, and a top-level `effort` change should be treated as starting the cache over. The way to limit the damage is timing. Make the change at a point where the cache is going to break anyway.

Two such points exist. One is the first request after a compaction of the conversation. Note the exact position: it is the request that follows the compaction, not the one that triggers it. The other is between conversations, for example when the agent starts on the next family.